**Notifications in a project's sidebar menu**

**Notifications** is an item in the sidebar menu of a Claude Code project (public beta on Pro, Max, Ultra, Team, and Enterprise plans), and it adjusts the notifications the Claude desktop app shows for that project. By default the app notifies you when Claude posts in the conversation or when a thread, the session working on one task, errors or needs your input. Through this item you can add a notification each time a thread finishes a turn, or turn notifications off for that project.